A journalist writing about non-engineers who build software with AI wants one well-documented example: a single person, a known company and a stated timeline.

Anthropic's customer Q&A with Twilio supplies one. Michael Carpenter is Director of Product on Twilio's Programmable Voice team and had spent 11 years at the company, helping developers build on its communications APIs. Over 51 days, working solo with Claude Code, he built the Feature Factory, a self-learning development system that turns a brainstormed idea into specs, tests, working code and documentation.

For the background paragraph, the journalist can describe Twilio as a provider of programmable tools and APIs. Developers and businesses use them to integrate voice, video, text messaging, email and authentication directly into their own applications.